Setting `max_tokens` higher than the chosen model allows gets a Claude API request rejected. The same happens when a request includes a tool definition with an invalid schema. Both mistakes are parameter validation failures, and the API reports them with HTTP status 400 and the error type `invalid_request_error`. Resending the unchanged request will not fix either one.